**Q: I use Claude Code for programming with my personal Max account. Claude Code is a work tool, so the Team and Enterprise data deletion rules are the ones that apply to me, aren't they?**

No, your case falls on the consumer side. Anthropic's consumer products include Claude Free, Pro and Max, and that category also takes in Claude Code when accounts from those plans use it. Because you use Claude Code through a Max account, your usage counts as consumer usage, and the same would be true with a Free or Pro account.

Data deletion for those consumer products is covered by separate guidance. The guidance for Team and Enterprise plans concerns Anthropic's commercial products, such as Claude for Work and the Anthropic API, so look for the consumer guidance when you want to know about deleting your data.